**Q: My shell always has my Anthropic API key exported for other projects. That can't affect a Docker Compose restore of self-hosted Claude Managed Agents, can it?**

It can. Compose hands those values to your server, and the server then uses them when it makes model calls. Clear them in the terminal where you run Compose commands:

```bash
unset ANTHROPIC_BASE_URL ANTHROPIC_API_KEY ANTHROPIC_AUTH_TOKEN
```

One more variable needs clearing before you bring the stack down. A restore calls for idle cleanup to be off, and a value for `CMA_SANDBOX_WORKSPACE_KEEP` left in your terminal can switch it on again:

```bash
unset CMA_SANDBOX_WORKSPACE_KEEP
```

Run all of the restore's `docker compose` commands from this same terminal.